A disk that fills up partway through an import in Claude Desktop for Claude for Government keeps the import from finishing, but you can recover by retrying. Clear room on the computer and start the import once more; any conversations that made it across the first time are skipped on the new run. Claude Desktop describes this situation with the message "Not enough disk space to finish the import".